**Q: I gave our telemetry destination an auth token for the collector through the Anthropic Terraform provider, and now I've lost my copy. I can read it back from the resource or the API, surely?**

A: You can't. The token lives in the `headers_wo` argument of `anthropic_telemetry_destination`, which is a sensitive, write-only map of strings. It holds the request headers that the API sends with every delivery, typically the collector's authentication header, for example `authorization`.

The API never returns the header values. Reads show only `header_names`, so you can confirm that a header called `authorization` is registered but not what it contains. Terraform doesn't store the values either. To send a new token, change it in the configuration and also change `headers_wo_version`.